**Who can write in the Month-End Closer template?**

Write access in Anthropic's Month-End Closer managed-agent template (anthropics/financial-services) belongs to one of the three isolation tiers. That tier carries `Write` and `Edit` alongside `Read`, and the other two tiers have neither `Write` nor `Edit`. It operates without any connector and is kept apart from untrusted documents such as vendor statements and supporting invoices. The template labels it the Write-holder, and its name is `poster`.